**How to handle coverage, handoffs, and updates with the Rootly plugin for Claude**

The Rootly plugin in the Claude marketplace has skills and slash commands for the moments when responsibility or information passes from one person to another.

**To see who is on call,** use the `on-call` skill or its alias:

```
/cover
```

The skill looks up Rootly on-call coverage and personal shifts, and it prepares shift handoffs. It also recommends coverage changes, drawing on schedule, workload, expertise, and explicit availability.

**To prepare a handoff directly,** use:

```
/handoff
```

This command prepares either a Rootly shift handoff or an incident commander handoff.

**To draft a message about an incident,** use the `incident-communications` skill, which has two aliases:

```
/announce
/brief
```

Working from Rootly incident evidence, the skill writes drafts of responder updates, executive updates, customer updates, or incident commander handoff updates. It is intended for stakeholder briefs and drafts of status updates.

Handoffs therefore appear in three places in the plugin. Shift handoffs are part of `on-call`, incident commander handoff updates are part of `incident-communications`, and the `/handoff` command prepares either kind of handoff.

Two further aliases lead to skills for other tasks: `/alert` stands for `alert-triage`, and `/action` stands for `retrospective`.